**Rule created, but token exchange is rejected**

A Claude API federation rule can be created successfully and still fail later, when a workload exchanges its JWT for a token. One reason is that the rule's target service account is not a member of the single enabled workspace resolved for that call. Service accounts count as implicit members of the default workspace, so the gap shows up with other workspaces. Membership goes unchecked during the beta `POST /v1/organizations/federation_rules` call and is enforced at exchange for rules enabled through `workspace_ids` or `applies_to_all_workspaces`. A rule with nothing but the legacy `workspace_id` binding skips this enforcement.